**Lab exercise: give a release-notes agent a house style (Python SDK)**

In this exercise you prepare a memory store, the beta Claude Managed Agents feature that keeps text documents available across sessions. The agent will draft release notes and should follow the same style each time. `client` is an initialized Python SDK client.

*Step 1. Create the store.*

```python
store = client.beta.memory_stores.create(
    name="Release Notes Style",
    description="House style and product naming rules for release notes.",
)
print(store.id)  # memstore_...
```

Write the description for the agent as its reader, because the agent receives it and learns from it what the store holds. Keep the printed `id`: attaching the store to a session requires it. C# and Go users write `Name`, `Description` and `ID` for the same fields.

*Step 2. Add a first memory.*

```python
client.beta.memory_stores.memories.create(
    store.id,
    path="/tone.md",
    content="Use the present tense. Lead with the user-visible change.",
)
```

This step is optional. It places reference material in the store before any agent has run. The call needs the store ID, a `path` and the `content`, which must stay within 100 kB (around 25k tokens).

*Step 3. Check the result.* Open the memory in the Claude Console or read it through the API. The path `/tone.md` is its address. Both routes let you edit memories directly, which is how you tune, import or export them. The store is scoped to its workspace.

*Question.* Do you have to tell the agent where the store is mounted? No. Once the store is attached, a note about each mount is added to the system prompt automatically.